**Q: Since replacing the setup-created CA on our Claude Enterprise MCP tunnel involves `helm upgrade` anyway, can I bump the chart version in the same command?**

No. To rerun setup after deleting the stored certificate authority (CA), upgrade at your recorded chart version and digest, with no further edit:

```bash
helm upgrade mcp-tunnel \
  oci://us-docker.pkg.dev/anthropic-public-registry/charts/tunnel:<chart-version>@<chart-digest> \
  -n mcp-tunnel \
  -f values.yaml &&
  kubectl -n mcp-tunnel rollout status deployment/mcp-tunnel &&
  kubectl -n mcp-tunnel get pods -l app.kubernetes.io/component=gateway
```

Fill the two placeholders from your records, or use a recovered digest. The follow-up commands check the rollout and list the gateway pods. Argo CD installs skip `helm upgrade` and start a manual sync instead. If setup fails, correct the error and run it again before continuing.